**A support backlog the whole team should see**

Priya leads a support team of six. Each Monday she asks an AI assistant to summarize the open escalations, then copies the answer into Slack, and her teammates' follow-up questions come back to her.

Claude Tag, which is Claude working inside a team's Slack, fits this job when she asks in the team's channel. Where a person messages Claude decides whose tools and accounts it uses. In a channel, Claude reaches external systems through the connections that an organization admin set for that channel, and the work is attributed to the agent's own accounts instead of to Priya.

She types `@Claude` and her request in one message in the support channel. Channels are the best surface for shared work the team should see, and the summary lands where her teammates can read it and build on it.